Twenty minutes of searching PyPI have turned up no separate Claude library for Microsoft Foundry, and the developer of a car-wash booking assistant is starting to wonder whether one exists. He already has `anthropic` installed.

He has the class already. All six platform client classes of the Anthropic Python SDK are included in the base `anthropic` package, and each is imported from it directly:

```python
from anthropic import AnthropicFoundry
from anthropic import AnthropicVertex
```

The bracketed pip extras add the further dependencies that a given client needs. `AnthropicFoundry` needs none, so `pip install anthropic` is enough for the booking assistant. If the car wash later moves to Claude Models on Google Cloud (Google managed), the import still starts with `from anthropic`, and he runs `pip install "anthropic[vertex]"` to add the dependencies for `AnthropicVertex`.